**Timeline of a click marker, from recording to playback**

Anthropic's "Best practices for computer and browser use with Claude" (May 13, 2026), which applies to the Claude 4.6 family (Opus 4.6, Sonnet 4.6, Haiku 4.5) and Opus 4.7, describes recording a task and replaying it as context for Claude. A small colored circle travels through the whole process.

**At the click.** The sample click handler creates a step record with the action "click", a selector, coordinates, the URL, a timestamp, viewport dimensions and a human-readable description drawn from aria-labels, text content or a quick Claude call. It then draws the marker:

```python
screenshot = capture_screenshot()
step.screenshot = annotate_with_circle(screenshot, event.client_x, event.client_y)
```

**At review.** The circle helps the user verify that the recording captured the right element.

**When the prompt is written.** The marker is a recording artifact and not part of the live UI, and the prompt should say so. The sample `<demonstration_context>` block lists each recorded action as "Step N: description" and includes these lines:

```
- Each screenshot shows the screen state when an action was taken
- BLUE CIRCLES mark where the user clicked — these are recording annotations
- The blue highlighting is NOT part of the actual interface
- Your own screenshots will NOT have these markers
```

**When the message is assembled.** After a text block with the user's prompt and another with the context block, every step that has a screenshot contributes a label and an image:

```python
content.append({"type": "text", "text": f"[Step {i+1}: {step.description}]"})
content.append({
    "type": "image",
    "source": {"type": "base64", "media_type": "image/jpeg", "data": step.screenshot},
})
```

**During playback.** The circle serves its second purpose, which is showing Claude exactly where the action occurred.